A software engineer volunteering at her child's school opens the folder Claude used to build a lesson and wants to find the one place where all the content lives, along with a finished sample to compare it against.

For the `k12-lesson-plan-creation` skill in Anthropic's anthropics/k12-teacher-skills repository, that place is `lesson.json`. It is a single file with two top-level keys:

```json
{
  "shared": { … },
  "documents": [ … ]
}
```

`shared` is a content registry, where content is registered once. `documents` is an array, and each document in it is authored as free-form `sections` made of `blocks`. Claude writes the file in the working folder. On the Word path, the render command also copies it beside the documents it produces. The finished sample she wants is `references/example_lesson.json`, a filled-in worked example.